An HR systems developer at a logistics firm has a script that adds new hires to Zoom, but the first meeting can't be booked until each account is live. She wonders how her code should find out when that moment arrives.

The Zoom plugin in Anthropic's knowledge-work-plugins repository (partner-built/zoom-plugin) handles this in its "User and Meeting Creation Chain" use case. Step 2 of the chain is waiting for the new user to activate, and it sits between creating the user and creating the meeting. The step gives code for two approaches. Polling, labelled "Simple", asks Zoom for the user repeatedly until the status reads `active`. A webhook, labelled "Production recommended", has Zoom notify her server with a `user.activated` event. She could prototype with polling and move to the webhook for the deployed service, as the labels suggest.